**Comparing the Learning Commons tools with its stated capabilities**

The Learning Commons plugin for Claude deals with K-12 standards, skills, and learning progressions. Its Claude marketplace page (claude.com/marketplace/plugins/learning-commons-knowledge-graph) describes the plugin in two ways: with a sentence about what users can do after connecting it, and with a list of three tools. The two descriptions can be set side by side. The pairing below rests on the wording of the tool names, which echo the capabilities closely.

| Capability after connecting Learning Commons to Claude | Tool whose name matches |
|---|---|
| Aligning with the academic standards of all 50 states | `find_standard_statement` |
| Breaking standards into granular learning components | `find_learning_components_from_standard` |
| Tracing learning progressions | `find_standards_progression_from_standard` |

All three names begin with `find_`. Two of them, `find_learning_components_from_standard` and `find_standards_progression_from_standard`, end in `_from_standard`, while `find_standard_statement` does not. A small spelling difference is easy to miss: the progression tool uses the plural, "standards_progression", whereas the statement tool uses the singular, "standard_statement".

The word "standard" appears in every tool name, and standards also run through the capability description. Alignment is to the standards of all 50 states, and the learning components are what a user gets by breaking those same standards into granular parts.